**Telling a Claude Tag channel's own setting from an inherited one**

A null check is the wrong way to decide whether a Slack channel in Claude Tag sets a value itself or inherits it. The caller should look at which settings level supplied the value. Anthropic's beta API reports that level for each value in both of these reads, with or without `include_inherited`:

```
GET /v1/organizations/claude_tag/slack_channels/{id}
GET /v1/organizations/claude_tag/slack_workspaces/{id}
```

The field that carries it, in Get Slack Channel and in Get Slack Workspace alike, is `sources`.